**Host-assigned server label (MCP Skills extension)**

The host-assigned label in the MCP Skills extension (`io.modelcontextprotocol/skills`) ties a skill to the MCP server it came from. Hosts MUST tag loaded skill content with its originating server and MUST bind resource reads to that server using the label. A cross-server read, one directed at a different server, requires explicit approval for each call, and the approval names both servers.